The "Meeting SDK (iOS) Pointers" page of the Zoom plugin, a partner-built plugin in Anthropic's knowledge-work-plugins repository, gives practical guidance on how to begin an iOS integration of the Zoom Meeting SDK. Its advice is to "Start with default UI until basic join/start works", meaning the SDK's default interface is kept until the app can join and start meetings. It also tells developers to confirm the camera and microphone permission flows.